**Q: My HTTP wrapper fills in `null` for any field I don't set. I figured null always means "leave this alone" when updating a service account on the Claude API. Safe assumption?**

That holds for only one of the two body parameters. On the Update Service Account endpoint, `POST /v1/organizations/service_accounts/{service_account_id}`, `organization_role: null` leaves the role unchanged, whereas `description: null` clears the description and stores it as an empty string. This body, for example, keeps the role and wipes the description:

```json
{
  "description": null,
  "organization_role": null
}
```

To preserve the description, your wrapper has to drop the key entirely. Omission is the one behavior the two parameters share: leaving out either `description` or `organization_role` keeps its current value.